Without any setup by an administrator, a person can connect Claude Desktop to a Claude API account, either by entering an API key or by clicking **Sign in with Claude Console**. Two conditions apply: the app must be version 3.1623.1 or later, and the device must have no Claude Desktop configuration. The way in is a link on the standard sign-in screen, which leads to the screen titled **Use your Claude API account**.